Connector credentials, which belong to the integrations linking Claude with outside tools, are held apart from the environment where a cloud session runs. Every such session gets a separate, isolated virtual machine, and the credentials stay outside it. Anthropic describes this arrangement as one of its protections for sensitive business data, and it applies to the new Claude experience on Enterprise.